**Q: Hi! Filling in federation config for the Claude API, and every ID I was given has a little prefix except the organization one. Did somebody chop it off?**

Nothing is missing. In Workload Identity Federation, the organization is identified by a UUID, while the other three objects use tagged IDs that begin with a prefix:

| Object | ID format |
| --- | --- |
| Federation rule | `fdrl_...` |
| Service account | `svac_...` |
| Workspace | `wrkspc_...` |
| Organization | UUID |

Put the UUID in `organization_id` if you call `POST /v1/oauth/token` yourself, or in `ANTHROPIC_ORGANIZATION_ID` if the Anthropic SDK performs the exchange. To confirm that you have the right value, open the Organization page in the Claude Console, which displays it.